**How many tools come with the Datadog connector for Claude, and what areas do they cover?**

The Datadog connector lists 24 tools on Claude's marketplace. Grouped by what their names refer to, they break down this way: two for logs, two for events, three for metrics, one for monitors, three for traces and spans, two for incidents, one each for hosts, services, service dependencies and dashboards, four for notebooks, two for RUM events, and one for MCP feedback. Many of the names start with `search_datadog_` or `get_datadog_`, as in `search_datadog_logs` and `get_datadog_trace`, while three start with `aggregate_`: `aggregate_events`, `aggregate_spans` and `aggregate_rum_events`.